Marco, an intern in his second week, has been handed a sample program for a BlueField device and told to rename one command-line flag, drop another, and add a new one. He isn't sure in what order the flag-handling calls are meant to go.

The doca-argp skill in the NVIDIA DOCA plugin, listed in the Claude marketplace, is intended for this. The listing describes it as a skill for hands-on DOCA Arg Parser CLI (command-line interface) work, on either a shipped sample or a new app that uses DOCA. Adding, removing and renaming flags are all named as covered tasks. The skill also covers wiring the parser's call sequence, which begins as follows:

`doca_argp_init` → register params → `doca_argp_start`

For Marco, this means that `doca_argp_init` comes first, the parameters are registered next, and `doca_argp_start` follows them.